**Tracing unexpected memory edits to a maintenance script**

A team suspects that its nightly script, which runs with its own API key, is altering a Claude Managed Agents (beta) memory store. Filtering the store's change history by `api_key_id` shows what that key changed, with the latest changes at the top. Had the suspect been an agent session, `session_id` would be the filter to use. The history is served by `GET /v1/memory_stores/{memory_store_id}/memory_versions`, named ListMemoryVersions, which also accepts `memory_id`, `operation`, `created_at_gte` and `created_at_lte`.